**Surely the Claude SDK thread helper gives up on threading once a fresh replay also can't be continued? That seems like the obvious default.**

That isn't the default for a helper you create yourself. With message threads (beta), a replay is a new create request holding the full conversation. Sometimes the first continue request after a replay returns `thread_not_found` again, which suggests that the API might be unable to store that conversation. A helper with default settings then replays the whole conversation on every turn. To make it stop using `thread` in that situation, create it with `unsupported_request_behavior` set to `continue_unthreaded` (those are the Python names; TypeScript spells the option `unsupportedRequestBehavior`). A tool runner that creates its own thread has this setting by default.